# Following one work item from queue to container

A work item is a unit of work that a self-hosted Claude Managed Agents environment places on a queue for your infrastructure to claim. The simplest consumer is `EnvironmentWorker.run()`, which polls and executes tools inside a single process. Giving each session a container of its own requires separating those two jobs. A thin orchestrator then iterates the mid-level work poller and starts a fresh container for every item it receives.

The item reaches the orchestrator through one of three beta entry points. Python uses `client.beta.environments.work.poller(...)`. TypeScript uses `new WorkPoller({client, environmentId, environmentKey, autoStop})`, imported from `@anthropic-ai/sdk/helpers/beta/environments`. Go uses `environments.NewWorkPoller(ctx, client, environments.WorkPollerOptions{...})`.

Before launching anything, the orchestrator examines `work.data.type`. Any value other than `"session"` means the item is skipped. Only code that dispatches containers itself needs this test, since `handle_item` performs it internally.

The item's fields next become environment variables. Its own identifier, `work.id`, is injected as `ANTHROPIC_WORK_ID`. The session identifier sits one level deeper, in `work.data.id`, and becomes `ANTHROPIC_SESSION_ID`. The value of `work.environment_id` fills `ANTHROPIC_ENVIRONMENT_ID`, and `ANTHROPIC_BASE_URL` is passed through unchanged.

One credential crosses into the container: `work.secret`, injected as `ANTHROPIC_WORK_SECRET`. It is scoped to the session and also authorizes access to memory stores. It belongs only in the sandbox serving that session and must never appear in a log. The orchestrator keeps `ANTHROPIC_ENVIRONMENT_KEY` for itself, because that key opens every session in the environment. A worker can run on the secret alone from `ant` CLI 1.32.0, Python SDK 1.5.0, TypeScript SDK 0.125.0 or Go SDK 1.72.0 onward.